One of a portfolio manager's holdings reports results next week. He wants a single organized view of what the market expects and which items deserve attention.

The Earnings Previews skill in the S&P Global Plugin generates a structured preview for an upcoming earnings report. It includes consensus estimates, recent guidance, analyst sentiment and key things to watch, all sourced from S&P Capital IQ. The plugin's README, in Anthropic's `anthropics/financial-services` GitHub repository, shows how brief the request can be:

```
Give me an earnings preview for Salesforce.
```

The skill requires an S&P Global LLM-ready API subscription. Because the README states that generated outputs and data are not guaranteed to be correct, he should verify the preview before relying on it.